**I'm new to streaming with the Claude Messages API. In what order do the events arrive?**

A reference answer in the evaluation set of the Claude Cookbook's Retrieval Augmented Generation guide, published July 2, 2024, gives this sequence for a Messages API stream:

1. A `message_start` event opens the stream.
2. Content blocks follow, and each block has its own start, delta and stop events. A delta event carries an update to the block.
3. `message_delta` events come after the content blocks.
4. A final `message_stop` event ends the stream.

`ping` events may also be dispersed throughout the stream, so they have no fixed place in that order. Write your handler so that a `ping` between any of the other events does not break it.